Claude Code began the example dashboard refactor in Anthropic's article "Build responsive web layouts" (October 10, 2025) with an audit. It scanned `layout.css` for fixed-width styles and layout patterns that cause overflow on smaller screens, and found 3 specific issues, each reported with line numbers and recommendations. It then updated the CSS, replacing fixed widths with responsive alternatives (max-width, flex basis, and grid-template-columns with auto-fit) and adding media queries for breakpoint-specific adjustments.